`ExtraHeaders` accepts a `Dictionary<string, string>` in which each key is a header name and each value is that header's value. It is a property of `ClientOptions` in the Anthropic C# SDK, and a client constructed with those options includes the headers on every request it makes to the Claude API. An entry for `anthropic-workspace-id` looks like this:

```csharp
using System.Collections.Generic;
using Anthropic;
using Anthropic.Core;

AnthropicClient client = new(new ClientOptions
{
    ExtraHeaders = new Dictionary<string, string> { ["anthropic-workspace-id"] = "wrkspc_..." },
});
```